**`sso_login_initiated` in the Compliance API Activity Feed: where's the email?**

Look in `actor.unauthenticated_email_address`. An SSO login that has only been started happens before sign-in completes, so the Activity Feed attributes it to the actor type `unauthenticated_user_actor` rather than `user_actor`. That type keeps the address under its own key, next to `ip_address` and `user_agent`.

The `email_address` field is the one that `user_actor` uses for a signed-in claude.ai or Claude Console user, so code that reads only that key won't find the address on these entries. `sso_login_initiated` is just one example: any action that occurs before sign-in finishes gets the unauthenticated type. Check `actor.type`, then choose which of the two email fields to read.